A backend engineer at an events company is writing the server endpoint that authorizes attendees to enter embedded video sessions. He has the credentials but isn't sure which fields go into the data he signs, or what they are called.

The Zoom plugin's reference "Forum-Derived Top Questions (Meeting SDK)", in Anthropic's knowledge-work-plugins repository, gives six payload fields for a Zoom Meeting SDK signature:

- `sdkKey`
- `mn`
- `role`
- `iat`
- `exp`
- `tokenExp`

One name is easy to miss: in the payload, the meeting number goes in `mn`, although the reference's list of auth inputs calls it `meetingNumber`. Getting the fields right matters because the reference names signatures as the most common root cause of Meeting SDK problems. The engineer's endpoint is the correct place for this work, since the signature is generated server-side only.